First result, late result and progress update are terms of async tools on the Claude Messages API, a feature on select models such as Claude Opus 5.6 in which one tool call gets several results. The first result is the one in the `user` message right after the call. A late result is any later result for that same call. A progress update is a late result that is also a running result, meaning a `tool_result` block with `status: "running"` that leaves the call open.